# Organization plugin control in claude.ai and Cowork

On the Claude Team and Enterprise plans, an organization's Owners decide which plugins members can use in claude.ai and Cowork. They make that decision in **Organization settings > Plugins & skills**, at https://claude.ai/admin-settings/skills.

The central control is availability, a per-plugin setting that determines whether and how the plugin reaches members. An Owner gives each plugin one of four values:

* Hidden
* Available for members to install
* Installed for everyone
* Required

Because availability is set plugin by plugin, one organization can mix all four. An Owner might require one plugin, install a second for everyone, leave several for members to install if they want them, and hide the rest.

Owners aren't limited to plugins that others have published. An organization can add plugins of its own from three kinds of origin: a GitHub repository, a GitLab repository, or a zip file. A team that keeps an internal plugin in version control can add it from the repository, and a team that has the plugin packaged as an archive can add the zip.

These settings have a defined scope, which is members working in claude.ai and Cowork. Plugin policy for the Claude Code command line is set elsewhere, through Claude Code managed settings. When a single plugin should reach members in claude.ai and Cowork as well as developers in the Claude Code command line, the organization decides between **Plugins & skills** and managed settings, or uses the two together.